**Q: We're a small startup building a product on the Claude Agent SDK for Python. I figured Anthropic's terms only cover our internal use, and stop applying once customers use our app. Correct?**

That is mistaken. Use of the Claude Agent SDK for Python is governed by Anthropic's Commercial Terms of Service (https://www.anthropic.com/legal/commercial-terms), and this includes using the SDK to power products and services that you make available to your own customers and end users. One exception exists: the Commercial Terms do not govern to the extent that a specific component or dependency is covered by a different license. Where that is the case, the component's own LICENSE file indicates it, so check those files for the parts you rely on.